**Five mistaken beliefs about Anthropic's developer tooling, corrected**

*"Anthropic only ships SDKs for Python and TypeScript."* There are eight. Java, Go, Ruby, C#, PHP and Rust join those two, and all are on GitHub under `https://github.com/anthropics/anthropic-sdk-<language>`. Anyone guessing the C# address should use the suffix `csharp`.

*"The C# and Rust SDKs are hard to get started with because there is no obvious place to look."* Each has a clear starting point. C# developers get the SDK as a NuGet package. Rust developers can open `api.md` in `https://github.com/anthropics/anthropic-sdk-rust` to read the method signatures.

*"`ant apply` is a bare command with no options."* `ant` is the Anthropic CLI, and `ant apply` is its command for keeping resources such as agents and vaults as version-controlled files. It takes six flags: `--dry-run`, `--yes`, `--force`, `--prune`, `--upgrade` and `--lock-file`. It also works with a file called `claude-lock.json`.

*"The CLI's session viewer is limited to the terminal."* The interactive viewer, `ant beta:sessions connect`, accepts `--web`, which provides a local viewer for the session. That viewer has rules governing its URL and how long it lasts, so learn them before depending on the address.

*"Terraform is only useful if the resources are created from scratch."* Terraform works with Claude Platform resources and can import ones that already exist. A related error is to assume that one credential fits everything Terraform manages. The credentials required depend on the kind of resource, so confirm them kind by kind.